The `hello-mcp` service gives the MCP tunnels quickstart on Claude Platform (research preview) a private Python server for Claude to call. Docker Compose runs it on `python:3.13-slim` with `/app` as the working directory. The script `hello_server.py` is mounted read-only, and the start command installs the `mcp` package before launching it:

```yaml
hello-mcp:
  image: python:3.13-slim
  working_dir: /app
  volumes:
    - ./hello_server.py:/app/hello_server.py:ro
  command: sh -c "pip install --quiet mcp && python hello_server.py"
  restart: unless-stopped
```